**"[900, 750] is outside the 1280x720 screenshot"**

That message is what a Python desktop driver should produce when a y of 750 arrives for a screenshot only 720 pixels tall. Nudging the value down to 719 would put the click on a spot Claude never picked. In a driver for the beta computer toolset, the screenshot-to-display conversion therefore stops before scaling and raises `ToolError`, imported from `anthropic.tools`. Below, `width` and `height` describe the screenshot and `DISPLAY_SIZE` is your constant for the real display.

```python
x, y = coordinate
if not (0 <= x < width and 0 <= y < height):
    raise ToolError(f"[{x}, {y}] is outside the {width}x{height} screenshot")
return x * DISPLAY_SIZE[0] // width, y * DISPLAY_SIZE[1] // height
```